During review of a deployment template for a container-image inspection service, two teammates disagree. One wrote `anthropic.claude-mythos-5-1` as the model name, and the other changed it to begin with `global.`. Each believes the other made a typo.

Both strings are real model IDs for Claude Mythos 5.1, and each belongs to a different Amazon Bedrock option:

- Amazon Bedrock: `anthropic.claude-mythos-5-1`
- Amazon Bedrock (bedrock-runtime): `global.anthropic.claude-mythos-5-1`

The team settles the question by checking which of the two the service calls. For bedrock-runtime, the template takes the ID that starts with `global.anthropic.`, and for the other option it takes the one that starts with `anthropic.`. Neither matches the Claude API form, `claude-mythos-5-1`, which has no prefix. Claude Mythos 5.1 is available only to organizations verified through Anthropic's verification programs.